The Primary Owner of a consulting firm's Claude Enterprise organization is deciding whether staff should begin on whatever Anthropic currently suggests or on one model she names. She would like to avoid revisiting the choice after each release.

Both paths are in Organization settings > Models, in the model dropdown under Default model:

- "Use Anthropic's recommended default" follows Anthropic's recommended model and updates automatically when new models are released. This fits her wish to leave the setting alone.
- "Choose a specific model" has her pick one model from a list. The list allows only models enabled under Model access on the same page, so a model she wants has to be enabled there first.

After selecting an option, she clicks "Save changes." The organization default applies to every member, though a custom role's default takes precedence for members assigned to that role.